**Denying Git and gateway access a second life**

Git and gateway access can return to code that you no longer trust as soon as an agent is unpaused on a self-hosted Claude Managed Agents server. All it takes is that the code's container or pod never ended. Suppose a dependency-update agent had begun deleting files before you paused it. Prior to the unpause request, look at what is still running and stop every suspect sandbox.